**Is there one long-running machine behind Claude Tag that all our Slack conversations share?**

No. Claude Tag sessions run in ephemeral sandboxes, meaning temporary isolated environments, on the same infrastructure that runs Claude Code on the web. Each Slack thread gets its own sandbox, so two threads in the same channel have two different ones. A sandbox also doesn't last indefinitely. When a thread goes quiet, its sandbox is released, and replying in that thread builds a fresh one. The thread and its visible work survive the rebuild, but files that existed only inside the old sandbox don't, so ask Claude to push files you want to a branch or post them in the thread.